**Recovering from a damaged `~/.claude.json` in `claude -p`**

A damaged `~/.claude.json` can cause a `claude -p` run of Claude Code to exit. Version 2.1.348 introduced a way to avoid that exit: the run can fall back on the most recent backup of the file that is still good and restore from it. Users turn this behavior on by setting `CLAUDE_CODE_RESTORE_CONFIG_FROM_BACKUP`.